**If I switch from inline content to `file_id` references, is the stored copy ZDR?**

*I'm tired of re-sending the same image in every Claude Messages request, so uploading once looks neat. I keep seeing the abbreviation ZDR and wonder whether it covers those uploads.*

ZDR stands for zero data retention, and uploads to `/v1/files` fall outside it. The Files API's ZDR status is "Not eligible". Uploading once works because Anthropic stores the file so that its `file_id` stays usable, and that stored copy is retained until you explicitly delete it or it reaches its configured expiration.

A developer who requires ZDR should weigh this before adopting the upload-once pattern, because the Files API does not qualify for it.